**Does capping the advisor just chop off the end of its plan?**

Not only that. When a cap is in place, the server tells the advisor model how many tokens remain, and the advisor adapts its guidance to that budget. This fits Anthropic's measurement on a hard reasoning benchmark, where advice averaging about 4,200 to 5,900 tokens uncapped saw near-zero truncation under a 2048 cap. The cap in question is `max_tokens` on the definition of the advisor tool (`advisor_20260301`), the Claude Messages API beta in which an executor model consults a stronger model.